"Good. Now suggest field names for Recipe." Suppose that this is the last user message in a request that also asks the Claude API for a summary. The response suggests no field names. Its `content` consists of one `compaction` block, whose summary notes that the user asked for them, with no reply text and no thinking beside it. This is how on-demand compaction works (beta, header `compact-2026-09-04`): the request that carries the `compaction` parameter is not a conversation turn.